Eighteen tools appear on one Claude marketplace listing for a motion graphics plugin. Three begin with "create" (`create_assets`, `create_comment`, `create_file`), three with "list" (`list_assets`, `list_comment_threads`, `list_files`), two with "delete" (`delete_asset`, `delete_file`), two with "read" (`read_documentation`, `read_xml`) and two with "rename" (`rename_asset`, `rename_file`). The remaining six are `capture`, `edit_xml`, `open_stewdio`, `resolve_comment_thread`, `send_feedback` and `write_xml`. The plugin that supplies them is Stewdio.